Fleet mechanics chat with a diagnostics assistant whose engine-log analyses run as async tools. The developer removes each result from a local queue the moment it is handed to the SDK, assuming the SDK now owns it.

The app uses the SDK's helper for message threads, the beta Messages API feature (header `message-threads-2026-08-12`) that keeps a conversation on the server for a short time. The assumption holds only partly. When the helper replays the conversation into a new thread, it resends async running results and late results just as the app sent them, so those need no rebuilding.

A failed call is different. If a call to the helper fails before a response starts, and an API error counts as such a failure, the helper drops the messages passed to that call. Keep each queued result until that point has passed, and on such a failure send the same messages again.